An application that reaches Claude through Bedrock, Vertex, Foundry, Claude Platform on AWS, or Claude Models on Google Cloud (Anthropic managed) may not have every feature found on Anthropic's first-party API. Estimating savings for a cost-reduction technique that cannot be deployed there serves no purpose. Confirm support on the target platform first, and drop unsupported techniques before any sizing starts. In the cost report, they appear with the reason for their unavailability in the "skipped" list.